**Model-specific gateway requirements for Claude Desktop on 3P**

Three LLM gateway requirements for Claude Desktop on 3P (third-party) each concern a particular group of models:

- **1M context header value**: the gateway must accept it. It affects models that the administrator marks as supporting 1M tokens.
- **Per-turn control header value**: the gateway must accept it. It affects messages on newer models, such as Claude Sonnet 5.5.
- **Request content**: the gateway must forward it unchanged. It affects models with preserved thinking, where the provider ties each thinking block to the `system`, `tools` and `messages` content that came before it.